Hiro, Primary Owner of his manufacturer's Claude Enterprise organization, wants most staff on the combined chat-and-task workflow but not the interns yet. He already switched it off in the interns' custom role and assumes that settles the matter.

It doesn't. When an Owner or Primary Owner turns on Chat and Cowork unified for an organization with eligible custom roles, a list opens with every eligible role already selected, including roles where the setting was turned off. A role is eligible when it has both Chat and code execution selected. If the interns' role has both, it appears selected, and Hiro must clear it before he confirms.

Roles lacking Chat or code execution are grayed out in the list and not selected, so they need no action from him.